**Reporting a Claude Code bug: who receives it, and how much do they see?**

*I hit a bug in Claude Code and want to report it. Does my whole session get sent off automatically?*

Nothing goes out automatically. Run `/bug [report]` (its alias is `/share`) to report a bug or share your conversation. You pick how much session history to include, then confirm on a consent screen before anything is sent.

The destination depends on your connection. Signed in to Anthropic on a first-party connection, the report goes to Anthropic. On a third-party provider, or without Anthropic credentials, Claude Code saves the report to a local archive under `~/.claude/feedback-bundles/`, and forwarding it is up to you. The VS Code extension differs: from v2.1.229, `/bug` there opens the extension's own feedback dialog.